**Briefing: Anthropic's August 20, 2025 announcement for Claude business plans**

**The main change.** On August 20, 2025, Anthropic announced that customers on the Claude Enterprise and Team plans could upgrade to premium seats. A premium seat comes with more usage and with Claude Code, Anthropic's coding agent. The upgrade put the Claude app and Claude Code under a single subscription.

**A new API.** Anthropic introduced the Compliance API the same day. It gives Enterprise organizations real-time programmatic access to Claude usage data and customer content. Its stated purpose is better observability, auditing and governance, and it takes the place of manual exports and periodic reviews.

**Controls for admins.** Four administrative controls were announced alongside the seats:

- self-serve seat management
- granular spend controls
- usage analytics
- managed policy settings

**What customers said.** Anthropic quoted two customers. Behavox, a compliance and security company, was an early customer that bundled Claude for Enterprise with Claude Code and rolled it out to hundreds of developers. Artem Pikulin, its Senior Manager of Machine Learning Operations, said it "has quickly become our go-to pair programmer" and that its coding assistance consistently outperformed other agents.

The second was Altana, described as the AI-powered Product Network connecting the global supply chain. Peter Swartz, its Co-founder and Chief Science Officer, said Claude Code and Claude had accelerated Altana's development velocity by 2-10x, and added: "We're taking on significantly more ambitious projects as a result." Both assessments are the customers' own.